**My upstream only sends me webhooks. What do I put in the check function for an MCP event type?**

You leave it out. The non-normative server SDK guidance in SEP-3415, the Model Context Protocol (MCP) Events Extension (Final, created 2026-10-05), covers push-only upstreams with emit-only event types. A check function looks for changes since a cursor, and a push-only source has no cursor-addressable feed to query. In the example Python server SDK, you set `emit_only=True` on a class with no check function and call `server.emit()` once per upstream event:

```python
@server.event(
    name="incident.created",
    description="Fires when a new PagerDuty incident is created",
    emit_only=True,
    input_schema={ ... },
    payload_schema={ ... },
)
class IncidentCreated:
    pass

async def on_pagerduty_webhook(payload):
    server.emit(Event(name="incident.created", data={...}))
```

Clients can still poll this event type, because the SDK serves poll requests from its ring buffer of emitted events.